`sk-ant-api01-` and `sk-ant-admin01-` are the key prefixes to verify when the Claude Compliance API answers with a 404 whose message is only `Not found`. The first marks a Compliance Access Key and the second a Console Admin API key. Put the key in the `x-api-key` header and confirm that it begins with one of them. If both checks pass and a single path still returns `Not found` while other paths succeed, compare that path with the Compliance API reference.